A systems administrator at a design agency had set how many days chat sessions are kept. The agency is now moving to the view that combines chats and tasks, and she wonders whether that single number still covers every new conversation.

It does not cover them all. In Claude Desktop on 3P (third-party deployments), setting `desktopHome` to `standard` turns on Unified Claude, which shows chats and tasks in one place, and the app also reads `standard` when the key is unset. Under that mode some new conversations are tasks, and those fall under the task retention period.

Because she already uses `chatSessionRetentionDays`, she should configure the task retention period alongside it, so that new conversations which are tasks have a period set as well.